**Our coaching app has a friendly voice that we tuned on an older model. After moving to Claude Sonnet 5, should I expect the long replies to sound the same?**

Don't assume so. Prose style in long-form writing might shift on Claude Sonnet 5, as it can with any new model. Since your product leans on a particular voice, test your existing style prompts again and judge them against how Claude Sonnet 5 writes at baseline. If the voice you need is warmer or more conversational than what comes back, add an instruction along these lines:

```text
Use a warm, collaborative tone. Acknowledge the user's framing before answering.
```

Then compare a sample of long replies with the voice that your app is meant to have.